Bartholomew leads a support desk and wants to see how many tokens one agent uses when working with Claude in Slack. He pastes the agent's claude.ai user ID into the team's reporting script, which turns out to be the wrong kind of ID.

The script calls the legacy Claude Enterprise endpoint `GET /v1/organizations/analytics/usage_report` with a `read:analytics` API key. Its `claude_tag_user_ids[]` filter covers Claude Tag (Claude in Slack) and expects Slack user IDs, such as `U0123ABCDEF`, not claude.ai user IDs:

```
GET /v1/organizations/analytics/usage_report?starting_at=2026-06-01T00:00:00Z&claude_tag_user_ids[]=U0123ABCDEF
```

Two kinds of usage never match this filter: anything that is not Claude Tag, and Claude Tag usage that is not attributed to a single user. For a row per person, Bartholomew adds `group_by[]=claude_tag_user_id`. New integrations should use `GET /v1/organizations/analytics/usage`.